**We reach Claude through AWS and Google Cloud. Is the advisor tool only on the direct API?**

*And what's its data retention status?*

The advisor tool, which lets a faster executor model consult a higher-intelligence advisor model mid-generation, is offered on three platforms: the Claude API, Claude Platform on AWS, and Claude Models on Google Cloud (Anthropic managed). It is in beta on all three.

On retention, the feature is eligible for zero data retention (ZDR), with the caveat that restrictions apply to Covered Models. The advisor model's output is returned in the API response, and nothing is stored server-side after the response.